**Q: `lesson.json` for a math lesson in `k12-lesson-plan-creation`: where do the subject, standard and opening task go?**

Anthropic's skill registers them as keys under `shared`, the content that the lesson's documents pull from. `shared.subject` is `"Mathematics"`. `shared.smps` holds the 2–3 SMPs (Standards for Mathematical Practice), named verbatim. `shared.standard_code` and `shared.standard_text` hold the CCSS-M (Common Core math) standard, also verbatim. The opening task is `shared.anchor_task`, which has two facets:

```
{teacher: <launch script + facilitation note>, student: <the task as the student reads it, second person>}
```

The `teacher` side carries the script and the facilitation note, while the `student` side is written in the second person.